# Questions about subagents and agent teams in the Claude Agent SDK for TypeScript

**How can I tell that a task I just assigned is still blocked?**
Look for `openBlockers` in the `tool_use_result` of the TaskUpdate tool. Version 0.3.353 added it as an optional field. With agent teams on, it lists the IDs of unfinished tasks that block the task which TaskUpdate assigned or started.

**Does a subagent launched by another subagent return `tool_use_result`?**
Yes, from 0.3.353, which added `tool_use_result` to the result of a subagent that another subagent started.

**Can a `SubagentStop` hook inspect or reject structured output?**
Only 0.3.353 allowed it. That version let the hook block structured output or read it from `last_assistant_message`, and 0.3.354 took the ability back. Register a `PreToolUse` hook on `StructuredOutput` for this job.

**Can subagents use MCP tasks?**
Version 0.3.347 added MCP tasks for subagents. The same release added them on Bedrock, Vertex and Foundry, and with telemetry off. Two session conditions apply: `CLAUDE_AUTO_BACKGROUND_TASKS=1` and streaming input.

**Which version covers all of this?**
On 0.3.354, an orchestrator has the additions from 0.3.347 and 0.3.353 described here, apart from the `SubagentStop` access to structured output, which that release reverted.